**Why token-by-token writing needs scratch space**

A Claude model such as Claude Opus 5.6 produces its response token by token, where each token is a word or a piece of a word. If the answer begins at the very first token, there is no chance to try an idea or notice a mistake beforehand. Claude Platform's thinking feature supplies that chance: ahead of the answer, Claude can put the problem in its own terms, try approaches, verify results, and abandon the ones that fail.